`~~user feedback` is the placeholder that the product-management plugin in anthropics/knowledge-work-plugins uses for the user feedback tool someone connects. Intercom is the included MCP server for this category. Productboard, Canny and UserVoice are listed as other options, and the plugin's CONNECTORS.md says any MCP server in a category works.